**Two Claude APIs, one feature: if I want a short "here's what I'm working on" line while the model reasons, which one do I build against?**

Build against the Messages API, the only API that offers thinking titles. These are short status lines that stream while Claude thinks, and they are in beta. Stream the request, set `thinking.display` to `"titles"`, and send the beta header. Here is the request with the Python SDK:

```python
client = anthropic.Anthropic()

with client.beta.messages.stream(
    model="claude-opus-5-6",
    max_tokens=16000,
    betas=["thinking-display-titles-2026-12-01"],
    thinking={"type": "adaptive", "display": "titles"},
    messages=[{"role": "user", "content": "Plan a database index cleanup."}],
) as stream:
    for event in stream:
        if event.type == "thinking":
            print(event.thinking, end="", flush=True)
```

Managed Agents has no equivalent. An agent has no `thinking` field, which leaves nowhere to put a display setting. To follow an agent's progress, use session events instead.